Checkatrade is a plugin listed in the Claude marketplace, with its page at claude.com/marketplace/plugins/checkatrade. It has two jobs: finding local tradespeople in the UK and booking fixed-price work. Both happen inside the conversation, so the person using the plugin does not have to leave Claude to look for a tradesperson or to arrange a fixed-price booking.